**Migration checklist: moving Resumable Messages from the Claude API to Google Cloud**

Resumable Messages (beta, header `resumption-2026-10-08`) let a turn that stops early return a resumption token, which a later request sends to continue the turn. First confirm which offering you are moving to, because the two have different rules.

**Target: Claude Models on Google Cloud (Anthropic managed)**

1. *Stop relying on the default server timeout.* The server timeout is how long the API works on one request, and it defaults to 60 minutes. On this offering a request can end after 30 minutes, before that default, and it then carries no resumption token.
2. *Lower the timeout in your request builder.* Send the beta header and give the top-level `server_timeout_minutes` field an integer from 15 to 29, so that the turn can pause ahead of the 30-minute mark. The field generally accepts 15 to 60, so a value such as 45 carried over from the Claude API needs to come down.

```json
"server_timeout_minutes": 25
```

**Target: Claude Models on Google Cloud (Google managed)**

3. *Record the project with each stored token.* On the Claude API, only the organization and workspace that received a token can use it. Here the Google Cloud project fills both roles, so the resuming request has to come from the project that got the token.
4. *Remove any dependence on message threads.* They aren't available on the Google managed offering, and turning Resumable Messages on or off doesn't change that.

**Either target**

5. *Keep the expiry and storage logic.* A resumption token expires 24 hours after the response that returned it. It also grows with the incomplete block, so it shouldn't be stored in a column or header with a size limit.